A finance controller notices that spending on Claude in Slack has climbed. She wants to know which channels are responsible and to put a lid on both the total and the busiest one. So far she has been asking team leads to use it less.

For Claude Tag, Claude working in a team's Slack channels on Team and Enterprise plans, those controls sit on the Usage page, under Organization settings › Usage. It holds the organization spend limit (a monthly ceiling), the per-channel limits, and the per-channel spend breakdown. An Owner is the one who changes this page, so the controller sits down with an Owner. Together they read the breakdown, find the expensive channel, set its limit, and set the organization's limit.